# How to pilot Claude's Microsoft 365 connector with a small group

App assignment in Microsoft Entra is the recommended way to limit who can use the connector with work or school accounts before a wider rollout.

1. **Enable the connector.** On Team and Enterprise plans, an Owner turns it on in Claude organization settings. Users on individual plans can connect directly.
2. **Complete pre-consent setup.** A Microsoft Entra Admin does this. The basic permissions are `User.Read` for sign-in and the user profile, `openid` for organizational sign-in, `offline_access` to maintain access to data, `email` to view the email address, and `profile` for basic profile information. The updated consent set also requests write permissions, which stay unused unless write tools are enabled.
3. **Restrict access.** Use Microsoft Entra Enterprise App assignment to admit specific users or groups, for example by assigning only "IT Security Test Group" to the app.
4. **Expand gradually.** Add groups progressively as the deployment grows.

**Watching the pilot.** Every Graph API call that the connector makes appears in your organization's Microsoft 365 audit log, which you open through the M365 Compliance Center. Entries show the timestamp, user, operation performed, and resource accessed, and retention follows your Microsoft 365 audit policy. Anthropic additionally logs authentication and tool execution events.

**Withdrawing access.** Four methods exist:

- A user disconnects in Customize > Connectors.
- On Team and Enterprise plans, an Owner disables the connector in Claude organization settings, which affects all team members.
- Specific permissions are revoked in Microsoft Entra Admin Center.
- All permissions are revoked for the tenant in Microsoft Entra Admin Center.